`anthropic-efs-review-cases` and `anthropic-efs-review-responses` are two source identities, meaning session job labels, on the review role `anthropic-efs-${RoleDigest}-review` of a customer-held Amazon S3 bucket with Enterprise Frontier Safeguards (EFS) on Claude Platform. Their grants are identical: each can write, read and list review cases, read and list responses, and write summaries and notices. Neither can delete. The S3 statements behind these grants shut out the removal identity with this condition:

```yaml
StringNotEquals:
  aws:SourceIdentity: anthropic-efs-review-removal
```